A dental-imaging viewer's developer budgets as though her Claude Sonnet 5.5 coding agent will call a stronger model on half of its tasks. On Claude Platform that arrangement is the advisor tool: the model doing the work, the executor, can consult a second model, the advisor.

Anthropic's check points to far fewer calls. On September 24, 2026, Claude Sonnet 5.5 made one attempt at each of 20 problems from SWE-bench Pro, a coding benchmark, with a Claude Opus 5.5 advisor available. At `high` effort, its default, it consulted on 0 of 20. At `xhigh` it consulted on 3 of 20, or 4 with the system prompt that the advisor tool documentation suggests for coding. The consults fell on its attempts with the most turns.

The sample was small, so she should count consults on her own tasks at her intended effort level before setting the budget line.